**Setting the same system prompt twice**

Sending an identical system prompt in two consecutive updates adds at most one entry to an agent's history in the Claude Managed Agents beta. If the first request alters the prompt, it creates a version. The second request alters nothing, so the API hands back the version that already exists. This behavior is called no-op detection. In the Python example, with no other writes in between, both results report the same `version`.

```python
first = client.beta.agents.update(agent.id, system="You are a helpful assistant.")
second = client.beta.agents.update(agent.id, system="You are a helpful assistant.")
print(first.version, second.version)
```